A learner nearing the end of "Tool use with the Messages API" on Claude Academy should allow about 10 minutes, the listed time, for the one quiz that the course contains. Beyond it lie a lesson titled "Start fixing your own tools" and a completion badge. That single quiz is named "Course quiz".